# What a Claude Desktop usage report carries

When an organization with a Claude Desktop third-party (Desktop 3P) deployment turns on usage analytics, the app sends usage reports to Anthropic. A report holds a fixed list of items and nothing else:

- a session count, one for each conversation in the Claude or Code tab
- input, output, cache read and cache write token counts for each conversation and model
- an estimated cost in US dollars for each conversation and model
- the tab, such as `cowork`, and the date and time, such as `2026-08-27T21:00:01Z`
- the model identifier
- a random conversation identifier
- a random app installation identifier, which crash reports and product analytics also carry
- the app version, operating system type and version, processor architecture, and the fixed product label `claude-desktop`

Prompts, responses, file names or contents, tool names, tool inputs or outputs, folder or project names, connector names and host names are never in a report.

The cost is calculated on the device, either at Anthropic list prices or at rates that an administrator sets under **Models** on the **Connection** page. The label `list` or `managed` records which was used. A model ID that the app can't match to a Claude model, such as a gateway alias, gets no estimate unless a rate is set for that exact ID.

The model identifier is sent exactly as the provider or configuration identifies the model, so it can hold more than a name such as `claude-sonnet-5`. On Amazon Bedrock it can be an inference profile ARN, which includes the AWS region and account ID; Claude Desktop 1.52386.0 and later mask the account ID before sending. On Google Cloud it can be a resource path that includes the project ID.